**When a session `budget` can be set in Claude Managed Agents**

`budget`, the hard cap on a session's list-priced spend in Claude Managed Agents (beta), is create-only. It has to be present in the CreateSession request. Afterward, a session update (`client.beta.sessions.update` in the Python and TypeScript SDKs) can change it or remove it, but can never add one. The amount is in cents, so this session starts with a $25.00 cap:

```json
{
  "agent": "agent_abc123",
  "environment_id": "env_abc123",
  "budget": { "type": "limit", "max_list_cost": { "amount": "2500", "currency": "USD" } }
}
```